The best practices for working with untrusted content in Claude Code are five steps:

1. Review suggested commands before approval.
2. Avoid piping untrusted content directly to Claude.
3. Verify proposed changes to critical files.
4. Use virtual machines (VMs) to run scripts and make tool calls, especially when interacting with external web services.
5. Report suspicious behavior with `/feedback`.